**Tool changes reverted after trimming old messages**

An agent trims its history on the Claude Messages API and finds that a tool it added mid-conversation is gone, or that a withdrawn one is back. Dropping messages undoes the `tool_addition` and `tool_removal` blocks they contained. With async tools and threshold compaction, that trimming is allowed at a specific point, even if an earlier block had a call running. The point is a later `compaction` block that contains a summary and at which no async call was running.